An IT administrator at an accounting firm replaced a partner's laptop and brought over all of her Claude Desktop folders. Her chats appear on the new machine, but the services she had linked to Claude are disconnected, and she wonders whether the move failed.

This is expected in Claude Desktop on third-party (3P), which keeps conversations and settings on the device. When an administrator moves a user by copying the application-data directory and related folders to the same paths on a new device, the user still sets up three kinds of access again. She signs in to the inference provider if the app asks. She reconnects each connector, one by one. If she had saved the provider API key in the in-app configuration window, she enters that key again. The administrator should ask her to do these steps after she has confirmed that her chats, tasks, Code sessions, and projects appear.